**Q: Parsing `user.define_outcome` from Managed Agents List Events. Can I treat `rubric` as always text?**

No, write your parser for both shapes. The `rubric` field describes how the outcome is graded, and in the beta Managed Agents API it is typed as either a file rubric (`BetaManagedAgentsFileRubric`) or a text rubric (`BetaManagedAgentsTextRubric`). The temptation to skip the file case is understandable, because file rubrics are currently resolved to their text content. That is described as current behavior, though, and clients should still handle both variants. So when you read `user.define_outcome` events from `GET /v1/sessions/{session_id}/events`, keep a branch for the file rubric alongside the text one, even if you have only encountered text so far.